An infrastructure engineer at a fast-growing startup is uneasy that every AI request in her product travels down a single path to the model. Eve Legal, an AI-native platform for plaintiff law firms, shows one design for that concern. Anthropic's case study reports that Eve built the infrastructure around the models itself, as one custom harness, the software layer through which its workflows call Claude. The harness reaches Claude through three routes: the native Claude Platform, Amazon Bedrock, and Google Cloud. It switches between them automatically. The stated purpose is to keep workflows running as the company grows, and Eve had grown to over 1,700 firms and more than 12.5 million documents a month at the time of the case study.